`was not reopened` is text in a notice that the Claude Code VS Code extension can show after a reload. It means the conversation failed to finish opening twice in a row, so a new chat opened in its place. The original conversation is unchanged. To make another attempt at opening it, click **Open it anyway**.